**Making a temporary bump permanent**

Wei administers Claude Enterprise at a robotics startup. An engineer's cap was raised automatically, and Wei wanted to keep the higher figure, so he saved the same number again. The cap is still set to drop back.

That is how an automatic raise works. The raise is shown in the read-only `auto_raise` field of a member's per-user spend limit in the Claude API's beta organization endpoints, and Anthropic reverts it some time after `expires_at`. Setting the same amount leaves the raise in place, and the limit still reverts. Setting a different amount before the revert, through the API or in claude.ai, ends the raise for good: `auto_raise` becomes `null` and the limit isn't reverted, even if a later write sets the raised amount again. A later period's automatic approval can start a new raise on the same limit.